# Cloud session or local session in Claude Code: a decision guide

Claude Code can run in two ways. A cloud session works on a GitHub repository in an isolated virtual machine, and you can start one from Claude Desktop, claude.ai/code, Claude Mobile, or the terminal with `claude --cloud`. A local session runs on your own machine, in Claude Desktop, your terminal, or your IDE, where you see results immediately and can redirect Claude as it goes.

**Before starting, can you set clear limits on the task?**
If you can describe where the work begins and ends well enough that Claude won't need your input in the middle, a cloud session fits. Write those limits into the prompt, start the session, and review the pull request that Claude creates once it is done. Updating a changelog from commit history and a refactor with a defined structure are tasks of this kind.

**Are you thinking "I'll need to see how this goes first"?**
Treat that thought as a signal to consider a local session. It usually means the approach or the requirements are still unsettled, and local work lets you refine the request as you learn.

**Did the need for steering appear only after the cloud task began?**
Sometimes a task looks well bounded and turns out otherwise. When you realize mid-task that Claude needs guidance from you, use the "Open in CLI" option.

| Situation | Choice |
|---|---|
| Boundaries are clear up front | Cloud session |
| You want to watch early results before deciding | Consider a local session |
| Cloud task is underway and needs your direction | "Open in CLI" |